Anthropic's deployment guide for financial services, introduced on May 5, 2026, has two intended audiences. The first is AI leaders who are deciding where Claude fits inside their firm. The second is the engineers who will roll Claude out. Its contents include a product matrix, finance agent templates, customer stories, and a three-phase adoption playbook.